After years as a hands-on engineer, Tomasz is starting his own company and wonders how his days should be spent. He assumes he will code all morning and handle operations all afternoon. Anthropic's "The founder's playbook: Building an AI-native startup" describes a different job. Historically, it says, founders spent the bulk of their time in execution mode: writing code, managing people and handling day-to-day operational work. In an AI-native startup, the playbook argues, the founder becomes much less an individual contributor and much more an orchestrator of agents, which are specialized AI assistants. The founder's attention moves toward higher-order work, namely generating ideas and directing the systems that carry those ideas out. Those systems are AI agents, tools and whatever small team exists. For Tomasz, that means more deciding and directing, and less of doing each task himself.